`wait_20261101` is declared like this in the `tools` array of a Claude Messages API request, here with each wait limited to 10 minutes:

```json
{ "type": "wait_20261101", "name": "wait", "max_wait_seconds": 600 }
```

The entry gives Claude the wait tool of async tools, which it calls to pause until a slow custom tool's result arrives. `type` and `name` always have the values shown. `max_wait_seconds` is optional, and the application, not the API, enforces it. On a model older than Claude Opus 4.8, a request with this entry returns a 400 error.